**"Remove member" on the Claude Console Members page**

"Remove member" is found in the "More actions" menu (three dots) at the end of a member's row on the Claude Console Members page (platform.claude.com/settings/members). Its effect depends on the Workspace dropdown menu. With a specific Workspace selected, it removes the person from that Workspace once you click "Remove" to confirm. With the dropdown showing "All", it removes the person from the organization instead. Organization members with Admin or Billing roles cannot be removed from Workspaces.